`differentiation.json` is the common baseline for the set of documents made by Anthropic's `k12-lesson-differentiation` skill. Claude is told to write one complete copy of it during the output step. Each output path, whether it ends in a Claude artifact or in Word documents, makes its documents from this file. Its scope is content: it fixes what each document carries and does not determine how a page looks.